# Refactoring a long `ant` command into a YAML body

Commands for `ant`, the Claude API's command-line tool, tend to grow one flag at a time. This one creates an agent (agents are a beta resource, hence `beta:agents`) with two tools:

```bash
ant beta:agents create \
  --name "Research Agent" \
  --model '{id: claude-opus-5-6}' \
  --tool '{type: agent_toolset_20260401}' \
  --tool '{type: custom, name: search_docs, description: Search the documentation, input_schema: {type: object, properties: {query: {type: string}}}}'
```

Repeating `--tool` is correct. It is a repeatable flag, as is `--event`, and every occurrence adds one more element to an array.

The trouble starts when the agent needs a system prompt of several lines. The CLI has three input mechanisms, and the shape of the data decides among them. Flags suit scalars and short structured values, a document on standard input suits nested or multiline bodies, and `@file` references load file contents into string or binary fields. A multiline prompt points to stdin, where the CLI takes JSON or YAML:

```bash
ant beta:agents create --name "Research Agent (trial)" <<'YAML'
name: Research Agent
model: claude-opus-5-6
system: |
  You are a research assistant. Cite sources for every claim.
tools:
  - type: agent_toolset_20260401
YAML
```

The `<<'YAML'` construct is a heredoc, a block of inline text that the shell feeds to the command. Putting the delimiter in quotes switches off variable expansion within the block. This shortened body lists only the toolset, and the custom tool would be a second entry under `tools`.

Flags and the document can coexist. The CLI merges them, and a flag wins when both set the same field, so the request above carries the name `Research Agent (trial)`. Nothing in the document is dropped for lack of a matching flag: all of its fields are sent, nested ones included.